# Glossary: names met when opening a Managed Agents session in Rust

Claude Managed Agents is a beta feature, and the Anthropic Rust SDK exposes it under `client.beta()`, whose methods add the beta header themselves. Among the cloud platform clients, only `platforms::aws` and `platforms::google_cloud` have these methods.

**`BetaMonetaryAmount`.** This type holds a sum of money as a string of cents together with a currency. Twenty-five dollars is `BetaMonetaryAmount::builder().amount("2500").currency(BetaCurrency::Usd).build()`. The string `"25"` means twenty-five cents, not $25. The type is imported from `anthropic::types::beta`.

**`BetaCurrency`.** The currency half of an amount uses this type, for example `BetaCurrency::Usd`. It sits beside `BetaMonetaryAmount`, directly in `anthropic::types::beta`, with no `sessions` segment in the path.

**`BetaManagedAgentsBudget`.** A session's spending cap has this type. `BetaManagedAgentsBudget::limit(cap)` takes a `BetaMonetaryAmount` and returns the value that the `.budget(...)` method of `SessionCreateParams` accepts. Creation is the only chance to supply it, because an existing session cannot have a budget added. Its module is `anthropic::types::beta::sessions`.

**`BetaManagedAgentsSessionAsyncToolsParams`.** Async tools are switched on with this type while the session is being described: `.async_tools(BetaManagedAgentsSessionAsyncToolsParams::enabled())`. It also comes from `anthropic::types::beta::sessions`.

**`SessionCreateParams`.** This is the full description handed to `client.beta().sessions().create(...)`, and it shares the `sessions` module with the two types above.

**Trace link.** Each session has a trace at a URL built from a workspace and the session's ID:

```rust
println!("Trace: https://platform.claude.com/workspaces/default/agents/sessions/{}", session.id);
```

The `default` segment suits an API key in the Default workspace. A key in any other workspace needs that workspace's ID in its place.